The tunnel token is the secret that your tunnel stack, the software running inside your network, uses to dial in to an MCP tunnel on Claude Platform (research preview). In the Claude Console it is revealed from the tunnel's detail page: the eye icon labeled **Show token**, beside **Token**, fetches the value, and the copy icon lets you move it into the stack's secret store. Each reveal is written to your organization's Compliance API activity log, and so is each rotation.